**When Claude Code launches a bunch of sub-agents in VS Code, I lose track of what they're all doing. Is there any way to see them?**

Claude Code 2.1.269 added an agent map to the VS Code extension. An "N agents" pill in the footer opens a map of the session's sub-agents. The map has a card for each agent, a Stop agent action, and transcripts that are read-only, so they can be viewed but not edited.

The same release added a second way to follow along. In Focus view, running subagents got live progress rows, which appear under the tool-call groups.